For `response.parsed_output` to be typed as `{ paid: boolean } | null` in Anthropic's TypeScript SDK, write the JSON schema inline, mark it `as const`, and pass the object directly to the raw-schema helper for Claude structured outputs. The helper doesn't validate the response.

```typescript
import { jsonSchemaOutputFormat } from "@anthropic-ai/sdk/helpers/json-schema";

const response = await client.messages.parse({
  model: "claude-opus-5-6",
  max_tokens: 1024,
  messages: [{ role: "user", content: "The invoice was settled on Monday." }],
  output_config: {
    format: jsonSchemaOutputFormat({
      type: "object",
      properties: { paid: { type: "boolean" } },
      required: ["paid"],
      additionalProperties: false
    } as const)
  }
});
```

As the first line shows, that helper is `jsonSchemaOutputFormat`.